The QuickDesign Claude Code plugin distributes the QuickDesign skill, made up of `SKILL.md`, `references/`, `pipelines/` and `models/`, under `~/.claude/plugins/quickdesign/`. New versions of the skill arrive whenever the user runs `/plugin marketplace update`, with no manual `quickdesign init --skill-only --force`. A skill installed earlier through npm in `~/.claude/skills/quickdesign/` can stay, because the two live side by side without conflict. For a clean switch, the older copy is removed after the plugin is installed:

```bash
rm -rf ~/.claude/skills/quickdesign
```